**Worked example: reviewing two Android app plans against the Zoom plugin's scenarios**

A team lead has two draft plans for Android apps that embed Zoom meetings, and checks each against the high-level scenarios in the Meeting SDK skill of the Zoom plugin for Claude, a partner-built plugin in the anthropics/knowledge-work-plugins GitHub repository.

*Plan A: a coaching app.* The draft lists breakout rooms and in-meeting chat. That matches the plugin's training/coaching session scenario, which uses both flows. Two items from that scenario are missing, however. The first is lifecycle event tracking, which the scenario relies on for attendance and for session analytics, so the lead adds it. The second concerns upgrades. The draft refers to SDK enums, which are named sets of constants, and makes no allowance for their names changing. The scenario uses migration-safe handling for enums renamed across SDK upgrades, and the lead writes that into the plan.

*Plan B: a branded consult app for a clinic.* This draft covers screens in detail but has no entry for Android platform behavior. The plugin's branded healthcare consult scenario says: "Enforce strict permission and foreground-service handling." A foreground service is an Android service whose work is noticeable to the user. The lead adds one task for permission handling and another for the foreground service.

After the review, Plan A has gained event tracking and enum migration handling, and Plan B has gained strict permission and foreground-service handling.